**Guard options have no effect under the short id**

An administrator who copies `sec-default@builtin` from a `prependPlugins` list into `pluginConfigs` gets an entry that Claude Code doesn't read. The short form names the built-in guard, Claude Code's policy mod that loads before users' mods, only in the ordering list. For options such as `allowManagedModsOnly` or `allowModsToOverrideDenyRules` to take effect, they must be in managed settings, under `pluginConfigs`, and keyed by the one accepted form of the id, `cc-plugin-sec-default@builtin`:

```json
{
  "pluginConfigs": {
    "cc-plugin-sec-default@builtin": {
      "options": { "allowManagedModsOnly": true }
    }
  }
}
```